**Code review: delivering a late result on a message thread (Python SDK)**

The submitted code uses the Claude Messages API's message threads beta with async tools. It sends a *late result*, the outcome of an async tool call that finished after the conversation moved on.

```python
reply = client.beta.messages.create(
    model="claude-opus-5-6", max_tokens=16000,
    tools=tools_with_wait_tool,
    messages=[{"role": "user", "content": [
        {"type": "text", "text": "The export finished."},
        late_result,
    ]}],
    thread={"type": "continue", "previous_message_id": previous_id},
    betas=["message-threads-2026-08-12"],
)
```

Here `late_result` and `tools_with_wait_tool` are the author's own variables.

**Comment 1: remove `tools`.** Continue requests can't carry `tools`, so this returns a 400. The wait tool that async tools use must be in the list sent with `thread={"type": "create"}`.

**Comment 2: reorder the content.** The result is correctly in the request's first message, but it follows the text block. Move `late_result` ahead of all text.

**Comment 3: handle the 404.** Nothing catches `anthropic.APIStatusError`. A continue request that sends a result can come back as `thread_not_found`, including on a thread used seconds ago. On that code, replay your stored history and the result in a new create request.

**Comment 4: earlier messages are fixed.** The pull request description proposes correcting the last `user` message through a continue request after leaving a response out. A later request on a thread can't alter an earlier message. Make the edit in your own copy of the conversation, then replay it as a new thread.